**Q: I've got argument suggestions working on my MCP server with plain prefix matching. What else is expected of a good server implementation?**

The Model Context Protocol (MCP) 2026-07-28 specification lists four things that servers handling `completion/complete` SHOULD do. They should return suggestions sorted by relevance, implement fuzzy matching where appropriate, rate limit completion requests, and validate all inputs. Fuzzy matching is the conditional item, so judge whether it suits your arguments. Treat the last two as mandatory: the security requirements for completion separately state that implementations MUST validate all completion inputs and implement appropriate rate limiting.